In a veterinary clinic's scheduling integration, Amara wants her code to treat "that record doesn't exist" differently from "the service is broken." Once her failures became friendly sentences, the status code was gone.

The MCP TypeScript SDK v2 example server in the mcp-builder skill (Anthropic's anthropics/skills repository) keeps both the sentence and the code by using a custom error class:

```typescript
class ApiError extends Error {
  constructor(readonly status: number) {
    super(httpErrorMessage(status));
  }
}
```

Here `httpErrorMessage` is the example's function that turns a status into a message about how to recover. The request helper throws the class whenever the response is not successful:

```typescript
if (!response.ok) throw new ApiError(response.status);
```

The message stays readable for the model, which sees it as the tool result's text. The `status` property remains on the error object, so calling code can tell a 404 from other failures.